On a robotics club's firmware project, a volunteer chains `.name(...)`, `.model(...)`, `.system(...)` and the tools together and plans to finish with `.build()`, as with most Rust builders. The goal is a reusable Claude coding helper for the members.

Creating an agent for Claude Managed Agents (beta) in the Rust SDK (the `anthropic` crate) uses a different order. The name and model are set on `AgentCreateParams::builder()`. The system prompt and tools are chained after `.build()`:

```rust
use anthropic::types::beta::agents::{
    AgentCreateParams, BetaManagedAgentsAgentToolset20260401Params,
};

let toolset = BetaManagedAgentsAgentToolset20260401Params::new();
let params = AgentCreateParams::builder()
    .name("Coding Assistant")
    .model("claude-opus-5-6")
    .build()
    .system("You are a helpful coding assistant.")
    .add_tool(toolset);
let agent_id = client.beta().agents().create(params).await?.id;
```

The `toolset` value is the agent toolset, which can be configured further before it is attached, for example to turn off the web tools when the job doesn't need the web. Agents are persistent, so the club runs this once and stores `agent_id`.